Lawyers in private practice handle many clients at once, and context from one matter must not leak into another. In the corporate-legal (Corporate Counsel) plugin of Anthropic's claude-for-legal repository, that separation comes from matter workspaces, one per client or engagement. A thin file-management skill named `matter-workspace` maintains them for solo, small-firm and large-firm practitioners, and any substantive skill that has to identify its current matter consults it.